Two developers at a ticketing startup have different jobs this quarter. Tomás wants to add types to a JavaScript front end a few files at a time. Aiko has been asked whether the whole billing service should be rewritten in Go. Both wonder if the same tooling fits.

Only Aiko's question suits the `code-migration` skill in Anthropic's Claude Code Migration Kit. The skill is meant for requests to migrate, port or rewrite a codebase from one language to another, such as "migrate this to Rust", "port our Python CLI to TypeScript" or "should we rewrite this in Go?", and for requests for a migration feasibility assessment.

Tomás's work falls outside it. The skill's description excludes incremental JS→TS adoption, saying "that needs no machinery", and it also excludes single-file conversions.